Three labs share one namespace on a university Kubernetes cluster, and a postdoc wants her binder design run to clean up after itself without deleting a colleague's jobs. The cluster rules for Binder Gauntlet (Anthropic's anthropics/life-sciences repository) have the Claude Code session give every object a predictable name and two labels built from a short run id:

```
name:   <run-id>-<step>-<suffix>
labels: app=binder-design,run=<run-id>
```

Removal follows a fixed order. The session first lists what carries both of this run's labels, then removes objects by their exact names. It never removes by one broad label on its own and never works across namespaces. The reason the guide gives is that in a shared namespace a broad selector removes other people's work.